Naming a Model Context Protocol (MCP) server `localhost:8080` gets a Messages API request rejected on Claude Opus 5.6 and Claude Sonnet 5.6, because the colon is an unsupported character. Empty and overly long names fail the same way. On these two models, the beta MCP connector's name check also covers the `mcp_tool_use` blocks, which record MCP tool calls, when they are sent back to the API. The response is a 400 whose message states the limits and whose error code is `mcp_server_name_invalid`.